**Silencing the source during a warehouse move**

A regional newspaper copies its Claude activity events into a data warehouse every night to chart adoption by desk. The warehouse is moving to a new vendor, and the data engineer proposes switching recording off for ten days so that nothing piles up, then catching up afterward.

Catching up is impossible under that plan. The events come from the Compliance API's Activity Feed, and activity or transcripts that aren't captured while the Compliance API is off can't be recovered later, even after it is turned back on. The chart would have a permanent ten-day hole, and a Claude Enterprise organization would also lose local session transcript content for those days.

The safer change is to pause the nightly job that calls `GET /v1/compliance/activities` and leave the **Compliance API** toggle on. Only Access Transparency events, for enrolled organizations, are recorded through an off period.